**Decision Guide: Does Tseha Fit the Need?**

Tseha (Tseha.io) appears in the Claude marketplace with the tagline "Your coding standards, live in Claude." The listing presents it as the authoritative source of truth for an organization's development standards, delivered directly to Claude, with the stated aim that generated code matches how a team actually builds. The following needs can be checked against what the listing says.

**Generated code should follow house conventions.** Tseha provides development standards, which consist of an organization's coding conventions, project structure and framework-specific rules.

**Imports should come from approved packages.** Tseha provides package definitions, a record of which component packages are assigned to a project. Its listing says that this is so imports always come from approved sources.

**The organization runs several projects.** Tseha is scoped per project, and its package definitions are likewise assignments to a project.

**Developers should not have to ask for standards each time.** According to the listing, a user connects Tseha and signs in, and Claude automatically pulls the organization's standards, components and design tokens (its theme values) whenever it helps with design or front-end work. The listing says that this keeps AI-generated code consistent with the organization's system.

**Claude should change the standards themselves.** Tseha does not fit this need, because it is read-only. Claude retrieves information through it and does not write to it.